**Q: I edited a LaTeX file in Claude Science and clicked Done, but the PDF never changed. I thought Done always recompiles?**

Not in every case. On Enterprise plans, or when a `.tex` file opens with an **Edit** button, you select **Edit**, make changes and select **Done**, and Claude then saves the file and compiles a new PDF. The exception is a file that Claude made on your own compute, meaning your own computer or server instead of the cloud. For such a file, **Done** saves your changes without compiling them. Ask Claude for a new PDF to see the edits rendered.